Exceeding `workflows.max_agents_per_run` ends a dynamic workflow run in an error on a self-hosted Claude Managed Agents server. The setting (`CMA_WORKFLOWS__MAX_AGENTS_PER_RUN` as an environment variable) is the total number of agents that one run can start, not the number that it has at once. It defaults to `1000` and accepts values from `1` upward. The ceiling follows the store: `10000` with `store.backend: postgres`, and `2000` with `memory`.